# Blocking finding and non-blocking note: two review outputs compared

Reviewers of the Anthropic Terraform provider follow REVIEW.md in `anthropics/terraform-provider-anthropic`. A change that affects compatibility produces one of two written outputs. An ordinary break gets a blocking finding. A change that fits one of two allowed cases, either an error moved from apply to plan or a break that comes with a state migration, gets a note when its conditions are met and shown.

| | Blocking finding | Non-blocking note |
|---|---|---|
| Used for | A breaking change | An allowed case, for which no finding is filed on the change itself |
| Identifies | The resource type, the attribute path and the class of break | Which of the two cases applies |
| Describes | What an existing user sees, in Terraform's terms | What the pull request shows for each condition |
| CI content | Whether the `breaking-changes` job caught the break | Which of that job's findings the case accounts for |
| New `tools/tfcompat` row | Requested when the job missed a class it can see | Needed for neither case |

The finding also proposes a compatible alternative when one exists. REVIEW.md names five: deprecating first, accepting both spellings for a release, adding a state upgrader, narrowing the condition, and keeping the old default.

The note maps onto CI findings because the `breaking-changes` job, which runs `tools/tfcompat`, knows nothing of the allowed cases and has no allowlist. It is often red on them, and any of its findings left over after matching them to the declared change must be reported.